A data engineer at a marketing agency is designing a database table to hold Zoom activity for each day, and he needs column names before writing the loader.

The Reports reference in the partner-built Zoom plugin for Claude (GitHub repository anthropics/knowledge-work-plugins) shows an example response for the Zoom Daily Usage Report, which comes from `GET /report/daily`:

```json
{
  "dates": [
    {
      "date": "2024-01-15",
      "new_users": 5,
      "meetings": 25,
      "participants": 150,
      "meeting_minutes": 3600
    }
  ]
}
```

The response holds a `dates` array. Each entry in the example has five fields: `date`, `new_users`, `meetings`, `participants` and `meeting_minutes`. The values shown are sample data, so he takes only the structure from them. His loader loops over `dates` and writes one row per entry, with a column for each of the five fields.